**Briefing: Thomson Reuters, Claude Enterprise and Cowork**

Thomson Reuters makes software and research tools for professionals in legal, tax, accounting and compliance work. Its AI-powered platform is CoCounsel. When Anthropic published its Q&A with Joel Hron, the company's CTO, CoCounsel had recently passed one million users, and Anthropic described it as one of the most widely adopted AI tools in professional services.

*Internal use.* Inside the company, Claude Enterprise was added as a core AI capability for teams. The pilot of Cowork came more recently. Cowork is Anthropic's product for non-technical knowledge work, in which Claude is given access to local files and completes tasks autonomously. Thomson Reuters began the pilot to explore how agentic AI can support everyday enterprise workflows involving documents, spreadsheets and internal processes.

*Why Claude Enterprise.* Hron said it gives the company "the security posture, administrative controls, and reliability you need in a global enterprise environment." He also named data isolation, security controls and administrative oversight as areas where it gave Thomson Reuters confidence.

*Who uses it.* Adoption was not confined to engineers. By Hron's account, product, operations and business teams were already heavy users of Claude Enterprise. What Cowork contributes, he said, is structured workflow capability: non-developers can go further into automation and light prototyping using the documents and data they handle daily. His example was a product manager who describes a workflow, attaches the relevant files and generates a first-draft structure or analysis for the wider team to review.

*Status at the time of the interview.* "We are still in pilot mode, but the early signals are strong," Hron said.